**Is it true that the lbo-model skill's answer to Sources not matching Uses is a plug?**

Yes. In the common-errors table of Anthropic's lbo-model skill, part of the model-builder plugin in the financial-services repository, sections that don't balance are fixed by making one item the plug, calculated as the difference.

Two other entries deal with consistency problems of a similar kind. When a roll-forward doesn't tie, meaning a period's beginning balance differs from the prior ending balance, the fix is to verify the links between periods. When sign conventions are inconsistent, so that additions become subtractions or vice versa, the fix is to follow the template's convention consistently throughout.